**Troubleshooting guide: after the move to the latest version of Claude Security**

This guide applies to Claude Enterprise organizations after the retirement of the earlier version of Claude Security, announced in a Claude changelog entry dated November 23, 2026.

**A project is missing from the latest version.** Most Enterprise projects were moved automatically, but some weren't, including any that you had archived. Contact your account team about a project that hasn't moved.

**A project is there but paused.** The project's owner can click "Resume scans". Doing so turns on continuous monitoring, which is charged at token cost, so the owner should expect charges from that point.

**A project is being monitored although nobody resumed it.** Check whether it had a schedule switched on in the earlier version. Projects that did normally start continuous monitoring by themselves, and this is also charged at token cost.

**Webhook messages are being dropped.** First ask whether the webhook is a Slack webhook. All the others have a new signing secret and a new signature format. If the receiving system verifies signatures and hasn't been updated, its messages are dropped, and the fix is to update that receiver.

**A colleague can see a project that used to be private.** This is expected if the colleague has the "View all projects" permission. Members with that permission can now see moved projects that were private before the move.